Mei, a paralegal at a toy company, receives a contractor agreement governed by a foreign country's law. She needs to tell her supervising attorney whether the location changes who ends up owning what.

Step 5 of the `/ip-clause-review` skill, part of the ip-legal plugin in Anthropic's claude-for-legal repository, produces a jurisdiction note for this purpose. The skill's reasoning is that IP rules are jurisdiction-specific in ways that change the outcome. Claude is told to flag whether the agreement implicates any of four topics: moral rights, work-for-hire, implied license or patent indemnity exclusions.

Claude also states which jurisdiction governs the agreement and whether the practice profile flags that jurisdiction as standard, escalate or never. The practice profile is the team's file at `~/.claude/plugins/config/claude-for-legal/ip-legal/CLAUDE.md`, written by the cold-start interview. Mei's attorney reviews the note and decides.